No extra call for caps or spend is needed when a scheduled job reviews members' requests for a higher limit in Claude Enterprise. The requester's ID, their current effective cap and their spend so far in the period arrive with each pending request, as `actor.user_id` and as `amount` and `period_to_date_spend` inside the live `spend_summary`. The Spend Limits API list call that delivers them is, in the Python SDK:

```python
increase_requests = client.beta.organization.spend_limits.increase_requests.list(
    status=["pending"], limit=100
)

for increase_request in increase_requests:
    print(f"{increase_request.id}: {increase_request.status}")
```